**Am I right that changing access settings in the Claude Code Telegram plugin doesn't need a restart?**

Yes, unless you have turned on static mode. The Telegram plugin for Claude Code keeps all of its access state in a single file, `~/.claude/channels/telegram/access.json`. The `/telegram:access` skill commands work by editing that file, and the plugin's server re-reads it on every inbound message. A change such as approving a user or enabling a group therefore applies to the next message that arrives, with no restart. The exception is `TELEGRAM_ACCESS_MODE=static`, which pins the server to the config that was on disk when it booted.